**Lookup guide: matching an object to an Aleph deletion tool**

Aleph appears under plugins in the Claude Marketplace on claude.com with the tagline "Ask, analyze, act on FP&A data" (FP&A is financial planning and analysis). It connects Claude to live finance data and works in Claude for Excel as well as in Claude. Many of its listed tools begin with `delete_`, and the rest of each name identifies an object.

If the object belongs to a dashboard, five names are relevant:

| Object in the name | Listed tool |
|---|---|
| Dashboard | `delete_dashboard` |
| Dashboard page | `delete_dashboard_page` |
| Dashboard section | `delete_dashboard_section` |
| Dashboard theme | `delete_dashboard_theme` |
| Dashboard custom data connect | `delete_dashboard_custom_data_connect` |

When the object is a spreadsheet, folder or block, the matching names are `delete_spreadsheet`, `delete_folder` and `delete_block`.

For an automation or a custom skill, Aleph lists `delete_automation` and `delete_custom_skill`.

Connectors need a closer reading, because two similar names exist. One is `delete_mcp_connector` and the other is `delete_allowed_mcp_connector`. They differ by the word "allowed", and in both of them MCP stands for Model Context Protocol.

As an example, a finance analyst scanning Aleph's tool list for something that names a single dashboard page would find `delete_dashboard_page`, listed separately from `delete_dashboard` and `delete_dashboard_section`.